# Code review: path validation in a Python memory tool handler

This review covers a Python handler for Claude's memory tool, the client-side tool through which Claude asks your application to read and write files under `/memories`. The submitted check was:

```python
def check_path(path):
    if not path.startswith("/memories"):
        raise ValueError("Invalid path")
    return path
```

**Finding 1: the prefix test alone lets traversal through.** Confirming that a path starts with `/memories` is a good first step, but `/memories/../../secrets.env` passes it and can reach files outside the memory directory. Resolve the path to its canonical form and verify that the result is still inside. Python's `pathlib.Path.resolve()` and `relative_to()` are built-in utilities for this.

**Finding 2: traversal sequences are not rejected.** Refuse paths containing `../`, `..\\` or other traversal patterns, and watch for URL-encoded forms such as `%2e%2e%2f`.

A revision, for a handler whose storage is a local `/memories` directory:

```python
from pathlib import Path

ROOT = Path("/memories").resolve()

def check_path(path):
    if not path.startswith("/memories"):
        raise ValueError("Invalid path")
    lowered = path.lower()
    if any(s in lowered for s in ("../", "..\\", "%2e%2e%2f")):
        raise ValueError("Invalid path")
    resolved = Path(path).resolve()
    resolved.relative_to(ROOT)
    return resolved
```

**Finding 3: coverage.** Validation is required for every path in every command. Call `check_path` from `view`, `create`, `str_replace`, `insert` and `delete`, and twice from `rename`.

**Finding 4: reporting.** When the handler refuses an operation, tell Claude through the tool result: set `is_error` to `true` and place the message in `content`. Error handling for the memory tool follows patterns similar to those of the text editor tool.